A site reliability lead is deciding what her team's investigation tool should run on out of the box. She has kept the model working at its harder setting because she feared anything less would give vaguer answers.

One customer quoted on the Claude Platform page faced the same choice. Effort is the setting that determines how hard Claude works on a task, and the customer said: "Claude Opus 5.5 is the first model we'd default to at medium effort." In its testing, Opus 5.5 at medium matched Opus 5 on high effort while using 20 to 25% fewer output tokens. The customer also reported that on long, messy investigations Opus 5.5 always came back with a clear, actionable answer. The numbers come from that customer's testing rather than from Anthropic.